Chat, Cowork, and Code in Claude Desktop for Claude for Government all depend on the agent helper, while Cowork tasks and Advanced file analysis in Chat additionally depend on the Cowork workspace. The offline installer ships with both pieces. Any time a device lacks the version of either one that the app needs, the app fetches it over the network, so agencies allow the host that serves them, `downloads.claude.ai`.